PD-L1 is the public sample target for Binder Gauntlet, Anthropic's skill for designing de novo miniprotein binders. The guide describes it as "a well-studied, rigid, single-domain target with a known functional face." According to the guide, these properties make it a fair test of a user's setup and also an easy case for the method. It adds a warning that the targets users bring themselves will probably be harder.